A math-tutoring app written for an earlier Claude model contains a home-made function that guesses each problem's difficulty and picks a number of tokens for reasoning. The developer is considering Claude Sonnet 5.6 and asks whether the function should come along.

Claude Platform has two thinking modes with different controls. Extended thinking is the manual mode on earlier models, set through `budget_tokens`, and it is what the function was feeding. Adaptive thinking lets the model decide how much to think, steered by the effort parameter.

Claude Sonnet 5.6 has adaptive thinking always on, as do Claude Opus 5.6, Claude Fable 5.2 and Claude Mythos 5.1. With Claude Sonnet 5.6, the model makes the per-problem decision, and the developer steers it with effort, which defaults to `medium` on the Claude API.